Not every question about a Claude-based ticket router is a question about the language model. A support manager also wants to know whether tickets reach the right team, how soon they are assigned, how often they are reassigned or escalated, and what each one costs to resolve. Ten criteria that might be useful with or without an LLM answer such questions. They are cost per ticket, self-service deflection rate, agent productivity, escalation rate, customer satisfaction scores, average handling time, first-contact resolution rate, rerouting rate, time-to-assignment, and routing accuracy, and together they form the common success criteria for routing.